**Q: Merging managed sources in Claude Code can only make policy tighter, right? More sources, more restrictions. I was going to switch it on everywhere.**

No, merging can also widen what is permitted. When the managed setting `managedSourcesBehavior` is `"merge"` (Claude Code v2.1.242 or later), Claude Code adds entries from lower-priority sources to the policy, and those entries include `permissions.allow` rules.

For that reason, set `"merge"` only when developers can't create or edit an MDM policy or a managed settings file on their own machines. Where they can, stay on the default, `"first-wins"`. In that mode the source Claude Code selects supplies the policy, and lower sources contribute only the keys that Claude Code reads from every admin source.